**I'm writing an on-call runbook for our Terraform-managed Managed Agents deployments. What steps belong under "deployment stopped running"?**

First check whether the API paused it. That happens when a run of an `anthropic_beta_deployment` fails in a way that retrying won't fix, for example because its environment or vault was archived or deleted.

1. Read the deployment's `status`. It's read-only and shows `paused`.
2. Read `paused_reason` for the reason.
3. Fix the cause.
4. Unpause the deployment.

Keep the last step explicit in the runbook. The Anthropic Terraform provider doesn't resume a paused deployment, so an apply that repairs the environment or vault still leaves the unpausing to you.